The personal-data rules of Anthropic's small-business plugin, kept in `small-business/shared/personal-data.md`, govern seven skills first: `payroll-prep`, `plan-payroll`, `hiring-screener`, `tax-season-organizer`, `ap-processor`, `ticket-deflector` and `month-end-prep`. The rules are not limited to those seven. Every other skill in the plugin applies them the moment a connector returns one of the personal fields the file lists, such as a date of birth or a full card number.